**Q: What counts as a good benchmark note from skill-creator's analyzer?**

Each note that the skill-creator analyzer agent writes about benchmark results has to meet three requirements. It must state a specific observation, be grounded in the data rather than in speculation, and help the user understand something that the aggregate metrics don't show. The guidelines add that notes should be specific about which evals, expectations or runs they refer to, and should provide context that helps interpret the numbers. A sample from the instructions is "Without-skill runs consistently fail on table extraction expectations (0% pass rate)", which names the configuration, the expectations and the figure.